An administrator at a design studio is winding down the company's Claude Team plan. One of the studio's developers has a prototype running on the API credits that come with the plan each month, and he asks whether it will stop the moment the plan is cancelled. The answer has two parts. When a Claude Max, Ultra, or Team plan is cancelled or refunded, new monthly API credits stop. Credits that the account already has stay usable until they expire, and these included credits expire at the end of each billing cycle. The developer can therefore keep drawing on the current credits until their expiry, but he shouldn't count on a new monthly amount arriving afterward. The included credits can't be refunded, since they weren't purchased.